**What does a Bedrock client have to do when the agent pauses on a tool call? My code came from a Claude API project and only reads events.**

It has to act, or the session stays paused. In Claude Managed Agents on Amazon Bedrock (beta), a tool call can wait for approval, and the session waits with no time limit until your client either responds to the confirmation request or interrupts the session. When several calls are waiting, send each confirmation in its own request.

The gap in your code is understandable: on the Claude API, the agent toolset's calls (the built-in tools) don't wait by default. On Bedrock, that toolset defaults to `auto`, where a call may wait, or to `always_ask` where `auto` isn't available.